Read the error text first when the Claude API won't accept a JSON schema: if it names a nonstandard keyword, delete that keyword. Strip out unsupported features as well. Hand editing isn't the only route for unsupported constraints, since most, though not all, SDK helpers are able to transform a schema that contains them. These steps address the 400 error returned for a rejected structured outputs schema.